Delegation is one of the four core competencies (the 4Ds) of the AI Fluency Framework, taught in Claude Academy's course "AI Fluency: Framework and Foundations". It means deciding what work to do with AI versus what to do independently. Delegation emphasizes that a person's own expertise and judgment remain the foundation of effective AI collaboration. The other three competencies are Description, Discernment, and Diligence.